**We attach keys per workspace on Claude Platform. Can we give each department its own key on Claude Enterprise too?**

No, the scope is different there. On Claude Enterprise, a customer-managed encryption key (CMEK) covers the entire organization, and you're limited to adding a single key. Departments within one Claude Enterprise organization therefore share it.

Claude Platform works at the workspace level: you add the key in the Claude Console, verify it, and then attach it to a chosen workspace. The Claude Enterprise flow has no workspace selection. An Owner or Primary Owner adds the Google Cloud KMS key on the **Data and privacy** page under **Organization settings** in claude.ai, and it protects data written from then on.